The flashcards skill in the law-student plugin (anthropics/claude-for-legal) declares when it should be used: when the user says "drill flashcards", "make flashcards from" or "quiz me on cards", or otherwise wants to memorize rules. Its argument hint shows a subject followed by one mode flag:

```
argument-hint: "[subject] [--generate | --drill | --review | --stats | --session <n>]"
```

The five flags cover creating cards, drilling them, browsing the deck, viewing progress and running a session of a set number of cards.